Long conversations with Claude Fable 5.1 raise two practical questions. First, can a developer raise or lower effort for a later turn and keep the prompt cache valid? Yes, and the feature that does so is per-message effort. Second, after switching to another model or altering the conversation, are the earlier thinking blocks from Claude Fable 5.1 still usable? The conditions that decide this go under the name preserved thinking.